**`status.draining.removal_started` in `anthropic_beta_external_storage`**

`status.draining.removal_started` is a read-only Boolean in the Anthropic Terraform provider's `anthropic_beta_external_storage` data source. It is true once a delete has started removing the storage, which is a bucket in the organization's own cloud account that Anthropic writes inference data to. A removal that has started can't be undone. From then on the storage can't be attached, and another delete finishes the removal.

```
status.draining.removal_started   (Boolean)
```